Some Claude Code hooks need to act on the directory Claude is working in right now, which changes when Claude runs `cd` or enters a worktree. The `${CLAUDE_PROJECT_DIR}` placeholder doesn't answer that question, since entering a worktree mid-session leaves it at the directory the session started in. The value that does track Claude, giving the worktree root or the newly entered directory, is the `cwd` field in the hook's input JSON.